**`anthropic.openTelemetryTracesContentMode` and property precedence**

`anthropic.openTelemetryTracesContentMode` is a JVM system property that configures OpenTelemetry tracing in the Anthropic Java SDK, and it takes precedence over the environment. The same rule covers the other two tracing properties, `anthropic.openTelemetry` and `anthropic.openTelemetryTracesMaxContentBytes`. If a property and an environment variable both configure tracing, the SDK follows the property. The environment variables themselves are read only by clients built with `fromEnv()`.